**"The block is bound to a different conversation" with no named change**

On the Claude API, a model with preserved thinking, such as `claude-opus-5-6`, returns the 400 error "The block is bound to a different conversation" when a thinking block fails the prefix check. That check catches changes to the content before the block since Claude produced it. The message often goes on to name the change, but only where the API can tell. When it names nothing, you have to compare the requests yourself. One cause to look for is a compaction block that was sent while the messages it summarizes stayed in the history.